A product manager asks an engineer whether two models can be compared on the same assistant without cloning it or publishing a change that affects everyone. With Claude Managed Agents, a session can run a stored agent on a different model through the `agent_with_overrides` selector, passed when the session is created. The road trip planner quickstart uses it for its model picker:

```ts
client.beta.sessions.create({
  agent: { type: "agent_with_overrides", id: agentId, model: "claude-opus-5" },
  // ...
});
```

The override replaces the stored agent's model for that session only. The stored agent never changes: there is no copy and no new version, so one agent serves both sides of the comparison. If the manager later wants to vary something else, `system`, `tools`, `mcp_servers` and `skills` are overridable the same way.